**Who the Claude Fable 5.2 prefix check affects**

The prefix check on Claude Fable 5.2 returns a 400 error when thinking blocks are sent back after a mid-conversation change to `system`, `tools` or earlier messages. It matters for code that builds the Messages API `messages` array itself. Nothing changes when Claude Code, claude.ai, Claude Managed Agents or the Claude Agent SDK manages the conversation history. Conversations begun on Claude Fable 5.1 or Claude Opus 5.5 can continue on Claude Fable 5.2, though one that contains such a change can get the error.